**Security lead wants staff prompts treated like customer prompts**

*Our product runs on Claude, and we offer Enterprise Frontier Safeguards to customers. Meanwhile our engineers use Claude all day, and our security lead asked why their prompts aren't under it too. Is there a separate product or a different set of terms for that?*

The same EFS terms cover it. A platform company that offers Enterprise Frontier Safeguards (EFS) to customers can also get it for its internal organization, which is a separate organization for the staff's own use of Claude. EFS is in beta, and it's available under your agreement with Anthropic, such as the Internal use only terms, the Commercial Terms of Service (https://www.anthropic.com/legal/commercial-terms), and the Service Specific Terms (https://www.anthropic.com/legal/service-specific-terms).